To get from a goal to a spec for a whole project, a workshop participant is interviewed by Claude Code, which then produces the spec from that goal. The result is divided into pieces, each carrying acceptance criteria. Anthropic teaches this exercise as the spec step, titled "Spec the whole project," of its Claude Code, Level 2 workshop.